A freelance technical writer finds that an insulting comment he left on an issue in anthropics/claude-tag-plugins has disappeared. He asks who was allowed to take it down and whether anyone owes him an explanation.

Under the repository's Code of Conduct, that authority belongs to community leaders. They are responsible for clarifying and enforcing the standards of acceptable behavior, and they take appropriate and fair corrective action in response to any behavior they deem inappropriate, threatening, offensive or harmful. They have both the right and the responsibility to remove, edit or reject comments, commits, code, wiki edits, issues and other contributions that are not aligned with the Code. Removing his comment is within that scope. On explanations, the commitment is conditional: leaders will communicate reasons for moderation decisions "when appropriate," so a stated reason is not promised in every case.